Three response headers on the Compliance API's Download Code Artifact Content endpoint describe the download. `Content-Type` is `application/zip` for a ZIP archive and the stored MIME type otherwise. `Cache-Control` is `no-store, private`. `Content-Disposition` follows RFC 5987 in the form `attachment; filename*=utf-8''<name>`, where `<name>` is `{artifact_id}.zip` for a ZIP archive and `{artifact_id}.txt` for anything else, whatever the content is.